The "Email updates from Anthropic" setting on Claude Enterprise plans turns Anthropic's emails to members about new features, tips, and occasional offers on or off. Its reach is limited in two ways: it applies to email only, and it applies to one organization. A company that has more than one organization must change the setting separately in each. When an Owner changes it, members receive no notification.